**What a member has while a plugin update awaits its scan**

The existing version stayed with the member: that was the outcome for the waiting period that a January 7, 2027 Claude Platform release made possible. A new version could hold until its content scan took place, without displacing the plugin already in the member's hands. The updates that gained this ability were Git-synced updates to member-owned plugins.